**Q: How does Brainlabs tell which of its Claude skills get used?**

It uses the analytics API. Anthropic's case study on the media agency says the Brainlabs team is using that API to see which skills are actually getting used inside chains of thought. The aim is for the library to grow on the basis of evidence rather than enthusiasm. Skills are the custom extensions to Claude that Brainlabs employees author for their Claude Cowork deployment, and roughly 400 landed in the library in four weeks. CTO Ben Vincent said earlier versions of the library had become unwieldy from over-enthusiastic agent creation across the company.